To have Claude edit existing files, produce new ones and organize them where they already live, a user picks a working folder in Claude Cowork. The write access is what separates this approach from attaching files to a message, since completed work is saved to the folder itself. Selecting the folder is the act that grants permission: read and write authorization for that folder follows automatically from the choice.